On her laptop, a developer is trying out a genealogy tool that turns parish-record transcriptions into family trees using Claude Managed Agents. She has begun writing a small loader that reads a secret from a text file and passes it to the client.

The Anthropic TypeScript SDK resolves credentials without such a loader. Called with no arguments, the constructor uses `ANTHROPIC_API_KEY`, or `ANTHROPIC_AUTH_TOKEN`, or a profile created by `ant auth login`:

```typescript
import Anthropic from "@anthropic-ai/sdk";

const client = new Anthropic();
```

This is the preferred form for local development, and it avoids hardcoding a key. She sets one of the two environment variables or runs `ant auth login`, then deletes the loader. The constructor also accepts a key directly, as in `new Anthropic({ apiKey: "your-api-key" })`, but that option is only for situations where one specific key must be injected.